The `trigger` of a `compact_20260112` edit inherits its number from the old `context_token_threshold` when a tool runner moves from `compaction_control` to server-side compaction in the `anthropic` Python SDK 1.x. A threshold of 100,000 becomes an `input_tokens` value of 100,000. The exception is a threshold under 50,000, the API minimum, which has to be raised to 50,000.

```python
# 0.x
runner = client.beta.messages.tool_runner(..., compaction_control={"enabled": True, "context_token_threshold": 100_000})

# 1.x
runner = client.beta.messages.tool_runner(
    ...,
    betas=["compact-2026-01-12"],
    context_management={"edits": [{"type": "compact_20260112", "trigger": {"type": "input_tokens", "value": 100_000}}]},
)
```